**Picking up a long MCP operation after a disconnect**

Mobile clients lose signal, networks come and go, and client processes restart. A client in these conditions needs a way to find a slow operation again once it is back online. The Model Context Protocol's Tasks extension solves this with an identifier that outlives the connection: after reconnecting or restarting, the client calls `tasks/get` with the identifier it received earlier and continues polling. This durable handle is the MCP Tasks task ID, carried as `taskId`.